**Daily activity for each user**

To see what individual users did on one particular day, a client of the Claude platform's beta organization Analytics API pages through results with a cursor. Only one grouping dimension exists for this kind of activity: `"rbac_group_id"`, the sole value of the `BetaAnalyticsUserGroupBy` type. The endpoint that serves the per-user daily data is called List User Activity.

```
GET /v1/organizations/analytics/users
```